One deadline and one link are part of what makes a firm payment reminder work, according to an example published by Anthropic. The email's body names a single clear date for payment, May 2 in the sample, and its call to action is limited to one payment link. These points appear under "Why this works" in `firm-reminder.md`, a reference file of the invoice-chase skill in the Small Business plugin.